Claude Science (beta) in Claude has nothing to install. Code runs in the cloud by default, and work done in Claude follows the user from one computer to the next. It works alongside the chats, skills, and connectors the user already has in Claude. A long job started on a server or cluster can be checked from the Claude mobile app. On Team and Enterprise, an admin may need to turn on some of these features, and some aren't available to every organization.